The Office for Human Research Protections (OHRP), as described in the example text of the clinical protocol template in Anthropic's clinical-trial-protocol skill, considers unanticipated problems involving risks to participants or others to include, in general, any incident, experience or outcome that meets all of three criteria. The event is unexpected. It is related or possibly related to participation in the research. It also suggests that the research places participants or others at a greater risk of harm than was previously known or recognized.